Before launching a troubleshooting helper for airport check-in kiosks, a developer must decide how to screen the shell commands Claude requests. The helper already runs in a container, and her notes list dangerous programs to refuse.

For the Claude API's bash tool (`bash_20250124`), commands should be validated before they run, in addition to isolation, using an allowlist rather than a blocklist. A blocklist misses any command it didn't anticipate. A minimal Python check looks like this:

```python
import shlex

ALLOWED_COMMANDS = {"ls", "cat", "echo", "pwd", "grep", "find", "wc", "head", "tail"}


def is_allowed(command):
    try:
        tokens = shlex.split(command)
    except ValueError:
        return False
    return bool(tokens) and tokens[0] in ALLOWED_COMMANDS
```

This inspects only the first word, so the application must also decide which shell operators it allows. Even a check that rejects spaced operators misses `cat data.txt|grep x`. Validation is a tripwire for obvious mistakes, and isolation remains the real control.